**Ongoing access management with SCIM in Claude Enterprise**

SCIM directory sync lets a Claude Enterprise admin manage feature access from the identity provider (IdP). Adding a member to the appropriate IdP group grants access: on the next sync, they pick up the custom role assigned to that group. Removing them from the IdP group revokes it, with the permission removed on the next sync. Custom role permissions apply only to members whose role is set to "Custom."